**Why Claude Code's PowerShell tool denies `rd`, `rmdir`, `del` and `erase` on system paths**

When the PowerShell tool in Claude Code meets one of the `cmd` built-ins `rd`, `rmdir`, `del` or `erase` aimed at a system path (a drive root or the user's home directory are examples), a check denies the command. From Claude Code v2.1.283 onward, that denial can be turned off with the environment variable `CLAUDE_CODE_DISABLE_POWERSHELL_CMD_RM_DENY` set to `1`. A copy under the `env` key of a settings file is ignored. From Windows CMD:

```batch
set CLAUDE_CODE_DISABLE_POWERSHELL_CMD_RM_DENY=1
claude
```